**Q: We registered an external identity provider with the Claude API and need to change one setting on it. Do I have to resend the whole record?**

No. The record is called a federation issuer, and the Claude API's Update Federation Issuer endpoint does partial updates. Send `POST /v1/organizations/federation_issuers/{federation_issuer_id}`, putting the ID of the issuer you want to change in the `federation_issuer_id` path parameter. Every body parameter is optional, so the body can hold just the field you are changing:

```json
{"check_jti": true}
```

One field needs care: `jwks`, the signing-key configuration, is replaced in full whenever you set it. The call needs an OAuth access token with the `org:admin` scope, and archived issuers cannot be updated.